"I don't know what X means yet. Can you tell me?" is the response Claude is told to give when a user asks "who is X" or "what does X mean" and nothing is stored about X. Claude reaches that point only after two checks: the working-memory file CLAUDE.md first, and then the `memory/` directory, which holds full detail. The wording and the order are specified by the memory-management skill of Anthropic's productivity plugin in anthropics/knowledge-work-plugins.